**Q: One of our users told Claude "forget that" and the note was just gone, with no confirmation. I thought the app always prompted before deleting things?**

It doesn't prompt by default. In Claude Desktop 20.12914.0 or later on third-party (3P), where sessions run on the device, a user can ask Claude in a task or a chat to forget something, and Claude can delete the memory note that holds it. The deleted note can't be restored.

To get an approval step, set both `Write` and `Edit` to `"ask"` in the `builtinToolPolicy` configuration key. The prompt depends on both being set. Scheduled tasks are a separate case: Claude can't delete notes in a scheduled task.